**Python MCP server: how does a tool ask the client to generate text? Code, please.**

That request is called sampling in the Model Context Protocol (MCP): the server asks the connected client to call Claude for it. Give the tool a `ctx: Context` parameter and await `ctx.session.create_message`:

```python
@mcp.tool()
async def summarize(text_to_summarize: str, ctx: Context):
    prompt = f"""
    Please summarize the following text:
    {text_to_summarize}
    """

    result = await ctx.session.create_message(
        messages=[
            SamplingMessage(
                role="user",
                content=TextContent(
                    type="text",
                    text=prompt
                )
            )
        ],
        max_tokens=4000,
        system_prompt="You are a helpful research assistant",
    )

    if result.content.type == "text":
        return result.content.text
    else:
        raise ValueError("Sampling failed")
```

The prompt goes into a `TextContent` object, wrapped in a `SamplingMessage` with `role="user"`, and passed in the `messages` list. This call also sets `max_tokens` to 4000 and supplies a `system_prompt`.